**Which plan and seats for Claude Security?**

Two conditions apply, one for the organization and one for each person. The organization must have an active Claude Enterprise account, since Claude Security, the feature in Claude.ai that scans code for vulnerabilities and suggests patches, is a beta offered to Enterprise accounts. Separately, every individual who uses Claude Security needs a seat that includes Claude Code. Being a member of an Enterprise organization is therefore not enough by itself: check each intended user's seat type before you plan a rollout, because someone on a seat without Claude Code doesn't meet the requirement.